A tax preparer needs a view of her client's transactions from 1 April to 30 April 2026, and later one covering the client's whole history.

The tres-ledger-link skill in the TRES Finance plugin for Claude Code defines how dates work in a TRES Finance ledger URL. `fromDate` and `toDate` are UTC dates in `YYYY-MM-DD` format. `dateType` is one of `Month to date`, `Year to date`, `Last 30 days`, `Last month`, `Before this month`, `Custom date`, `All time`, `Year` or `Quarters`, with spaces URL-encoded. It is omitted for `Last 30 days`, the default. An arbitrary range such as April uses `Custom date`:

```
?fromDate=2026-04-01&toDate=2026-04-30&dateType=Custom%20date
```

For the full history, `dateType=All%20time` causes `fromDate` and `toDate` to be ignored, so the skill says to leave them out:

```
?dateType=All%20time
```